On her own Mac, a platform engineer at a game studio has a script that formats the team's usage with a helper tool she installed. It works in her terminal, but Claude Desktop shows nothing above the message box. A search for `sessionStatusLine` in `main.log`, in the logs directory, shows `ended with exit code` and the code 127.

She is building the status line for Claude Desktop on third-party (3P), which shows the first line her program prints and hides it whenever the exit code isn't 0. On macOS and Linux, code 127 means that a command the script runs wasn't found. The fix is to call each tool in the script by its full path. She can test by running the script from `/` in a new terminal window with Claude Desktop's `PATH`, which is `/usr/bin:/bin:/usr/sbin:/sbin`, and she restarts Claude Desktop after the change.